No paid eval run starts during the migration without a pause and a token estimate for the user. That pause is one of four fixed stopping points; the others follow the audit, the baseline, and each change. At all of them the user gets a brief check-in with findings, a recommendation and a single question. The Claude Code skill that stops this way is single-agent-loop, from Anthropic's single agent loop kit.